**After each round of `/claude-api hillclimb`, what am I supposed to write to `_state.json`?**

At most two fields change. The `/claude-api hillclimb` loop improves a Claude-powered app against a fixed eval, one change per round, and `_state.json` tracks where the loop stands. In the record-and-report phase after a round, you always update the round number. The `best` field changes only when that round's test score beats the current best.

Say round 1 scored 0.70 on test and is the best so far, and round 2 scores 0.68. The round number moves to 2 and `best` still refers to round 1. The condition is about the test score, so a higher train score alone does not move `best`.